**Q: I pay for Claude Pro. A colleague told me that Anthropic's Data Processing Addendum gets accepted automatically with the terms, so that rule covers my subscription as well, right?**

Your colleague is repeating guidance written for a different group of products. Anthropic's statement that the Data Processing Addendum (DPA) is incorporated into the Commercial Terms of Service, and is accepted together with them, concerns its commercial products. Claude for Work and the Claude API belong to that group. Claude Pro, like Claude Free, is a consumer product, and Anthropic covers consumer products in separate guidance, which is where to look for your subscription.

A further case applies to anyone who uses Claude via a third-party platform or service provider: the platform's terms of service govern that use.